**Reference card: limits to recall when building a Claude API request**

The context window is the token space that holds the conversation history plus the new output a Claude model generates.

**Capacity**

| Limit | General figure | Models with a 200k-token window |
|---|---|---|
| Context window | up to 1M tokens, depending on the model | 200k tokens |
| Images or PDF pages per request | up to 600 | up to 100 |

Most Claude models have the 1M-token window. Check the window and output limit of the specific model before relying on either column.

**Does it count toward the window?**

| Item | Counts? |
|---|---|
| System prompt | Yes |
| Tool definitions | Yes |
| Text messages in `messages` | Yes |
| Tool results, images and documents in `messages` | Yes |
| The current turn's output | Yes |
| Extended thinking in that output | Yes |

Since output shares the window with input, a prompt that nearly fills the window leaves little room for the answer.

**A limit that is not about tokens.** Request size limits apply separately. A request heavy with images or large documents might reach them while still below the token limit, so a low token count does not prove that the request will fit.

**API versus chat interface.** In the standard API behavior, previous turns are preserved completely and accumulate. Chat interfaces such as claude.ai can also manage the window on a rolling "first in, first out" basis. How long a chat lasts in such an interface is therefore a poor guide to how long an API conversation can grow.